A job that repeatedly checks the Claude Compliance API for local sessions with fresh activity needs a filter on the last inference call rather than the first. On `GET /v1/compliance/apps/sessions/local` that filter is `updated_at.gte`, which matches calls at or after the supplied time; `updated_at` offers no other comparison. The time is RFC 3339 and must state its UTC offset. Later activity can add a session to the result but cannot remove one. Sort order and pagination stay the same, and `created_at` filters can be applied alongside it.